`request completed` is the line to search for in the `mcp-proxy` log after a test tool call through a Claude Enterprise MCP tunnel. Run the search within 2 minutes of the call. For Helm, with the default install name `mcp-tunnel`:

```bash
kubectl -n mcp-tunnel logs -l app.kubernetes.io/component=gateway \
  -c mcp-proxy --prefix --tail=-1 --since=2m | grep "request completed"
```

For Docker Compose, in the deployment directory:

```bash
docker compose logs --since 2m mcp-proxy | grep "request completed"
```